**Two details that get missed when replacing a retiring model**

Swapping in the new model ID is only part of the job. Settings left out of the new `model` value are reset: an omitted `inference_geo` pin is lost, and an omitted `speed` becomes `"standard"`. Session-creation code that names a fixed agent version also keeps using the old version, and returns a 400 error once that version's model or advisor model is retired. In Claude Managed Agents (beta), the full fix is to update the agent with the settings resent, then set the version pin to the new version.